**Why fetched pages stay out of the orchestrator's context**

Giant web pages read during research stay with the agent that read them. Neither the frontier model coordinating the job nor the sibling agents ever hold that raw content in context, and what travels back to the coordinating model is a distilled report. The isolation comes from how Claude Managed Agents (beta) runs the orchestrator pattern: every worker instance gets a single focused sub-question and a session thread of its own.